**Q: I'm fairly new here. To get an install with the new certificate option, do I create a brand-new MCP tunnel in Claude Enterprise, or reuse the one we have?**

Reuse the existing tunnel. Follow the Helm setup or the Docker Compose setup from start to end as another install of an existing tunnel, and pick the new certificate option for it. On Helm, also use the `gateway.replicaCount` that you chose to keep all installs within three tunnel clients (pods and hosts), such as `1` beside one default install. The second install gets another install name, used in each of its steps and commands, and a new directory so that the first install's files aren't overwritten.